**Per-command host lists in the Claude Code sandbox**

With the sandbox on in Claude Code's auto mode, Claude can attach a host list to a sandboxed command, naming the hosts that command needs. The classifier, the model that reviews actions in auto mode, evaluates the hosts together with the command. An approved list opens those hosts for that single command and no others. Two settings disable the mechanism: when `strictAllowlist` or `allowManagedDomainsOnly` is on, Claude Code refuses the command's host list.